A computer science student, Ravi, found a bug while trying out the Model Context Protocol (MCP). He would like to report it and listen in on a group meeting, but he is looking for an application form and assumes that he needs permission first.

No application is needed. The first role on the MCP Contributor Ladder is Contributor, meaning anyone who has contributed to MCP in any form: issues, pull requests, group discussion, documentation, or help to others. It has no formal requirements and no minimum time, so filing the issue makes Ravi a Contributor.

The role grants no special access, but issues and group meetings are open to all. Pull requests vary by repository: on the specification repository they are opened by Members. Ravi can begin with MCP's Contributing guide and join the channels listed under Communication.